**`admin.blocked_message` and the gateway's spend-limit message**

`admin.blocked_message` is text that a Claude apps gateway appends to the message in its `429` response when a developer is over a spend cap. On gateway servers running v2.1.319 or later, the message gives the UTC date on which a cap above `"0"` resets:

```text
spend limit reached · resets Dec 1 · request an increase at https://go.example.com/claude-limits
```

A `"0"` cap produces no date, since a reset doesn't lift it. When several caps are exceeded at once, the message describes the one that resets last.